# Misconceptions about the dated headers of the Claude API

Two Claude API headers start with `anthropic-` and can hold a date, so they are easy to confuse in raw HTTP code.

**"`anthropic-version` and `anthropic-beta` are alternatives."** They do separate jobs. `anthropic-version` states the API version and is required. In cURL it reads `-H "anthropic-version: 2026-10-21"`. `anthropic-beta` holds beta feature IDs, the strings that name beta features, and is required only when a request uses such a feature.

**"The beta ID replaces the version."** A beta request keeps `Content-Type`, `x-api-key` and `anthropic-version`, and gains a fourth header. Refusal fallbacks on Claude Fable 5.2, a beta feature that re-runs a declined request on another model, show the pattern:

```bash
curl https://api.anthropic.com/v1/messages \
  -H "Content-Type: application/json" \
  -H "x-api-key: $ANTHROPIC_API_KEY" \
  -H "anthropic-version: 2026-10-21" \
  -H "anthropic-beta: server-side-fallback-2026-07-01" \
  -d '{
    "model": "claude-fable-5-2",
    "max_tokens": 16000,
    "fallbacks": [{"model": "claude-opus-4-8"}],
    "messages": [{"role": "user", "content": "Hello"}]
  }'
```

**"The two dates should match."** The date at the end of `server-side-fallback-2026-07-01` is part of the feature's ID. The array form of `fallbacks` accepts that ID or `server-side-fallback-2026-06-01`, and any other `server-side-fallback-*` value returns a 400, so rewriting the suffix to `2026-10-21` breaks the call. The `fallbacks` parameter has limits of its own: the Batches API rejects it, it is unavailable on Amazon Bedrock, Vertex AI and Microsoft Foundry, and it is not listed for Claude Platform on AWS.

**"`anthropic-beta` is the only header that comes and goes."** There are two conditional headers. `anthropic-beta` depends on the features that the request uses. `anthropic-workspace-id` depends on the key: it is needed when the API key is scoped to the whole organization, although Admin API requests refuse it.